**Q: My understanding is that the `gcroot` in the Zoom Video SDK WinForms wrapper exists to stop the managed object from being garbage collected. Is that right?**

Yes. In the Zoom plugin's Windows UI integration guide (anthropics/knowledge-work-plugins), the gcroot pattern is how native callbacks become managed events. `VideoPreviewHandler` is a native class deriving from `IZoomVideoSDKRawDataPipeDelegate`, and it needs a reference to the managed wrapper `ZoomSDKManager` so that it can fire events. It stores that reference as `gcroot<ZoomSDKManager^> m_managedHandler`, which prevents the wrapper from being garbage collected.

```cpp
class VideoPreviewHandler : public IZoomVideoSDKRawDataPipeDelegate {
private:
    gcroot<ZoomSDKManager^> m_managedHandler;  // Prevents GC

public:
    VideoPreviewHandler(ZoomSDKManager^ handler) : m_managedHandler(handler) {}
```

The managed reference is passed in through the constructor.